Five months ago, Fatima's colleague at their translation agency wrote "customer is lost" on a deal. The customer came back and the deal is open again, but the line still confuses anyone who reads the record. Fatima is tempted to have it removed.

The notes-hygiene check in `crm-autopilot`, a skill in Anthropic's small-business plugin, flags notes or activities older than 90 days that explicitly contradict the current deal state. Its examples are a note saying "customer is lost" on a deal still in an open stage, and a note with an outdated contract amount.

Removal isn't offered. The skill tells Claude to add a new note clarifying the current state and to never edit or delete the old note, following the rule "Append, don't rewrite history." With Fatima's approval, the deal keeps the original line and gains a note explaining where things stand.